**Metrics of the `inspection-to-capa` chain**

The `inspection-to-capa` chain in Anthropic's Claude for Manufacturing plugin claims two metrics: CAPA (corrective and preventive action) closure time and first-pass yield. Both are owned by the member skill `root-cause-capa`. The other member, `ncr-writeup`, also moves nonconformance closure time and escape response time inside the chain. The chain does not claim those two, because it is named for the corrective-action loop.